`THINKING` and `TOKEN_EFFICIENT` are the two environment variables read by `drive.py`, the Playwright script in the `verify` skill of Anthropic's claude-quickstarts computer-use-demo. `THINKING=Off|Adaptive|Extended` clicks the matching thinking radio button in the sidebar. `TOKEN_EFFICIENT=1` ticks the "Enable token-efficient tools beta" checkbox. The skill's example run uses the first of them, with port 18501, model `claude-sonnet-5`, tool version `computer_toolset_20260801` and a 240-second wait:

```sh
THINKING=Adaptive python drive.py 18501 claude-sonnet-5 computer_toolset_20260801 \
  "Take a screenshot, then zoom in on the taskbar and list the icons." out/ 240
```